# How to get an image accepted in Claude Code

Use these steps when Claude Code rejects a pasted or attached image with either of the following errors. Both mean that the image is beyond the API's size or dimension limits.

```text
Image was too large. Double press esc to go back and try again with a smaller image.
API Error: 400 ... image dimensions exceed max allowed size
```

1. **Go back.** Press Esc twice, as the first message advises, so that you can try again with a smaller image.

2. **Work out which pixel limit applies.** The API measures the longest edge, and the allowance depends on how many images the context holds.

   | Situation | Longest edge |
   | :- | :- |
   | A single image | Up to 8000 pixels |
   | More than 20 images in context | Up to 3000 pixels |

3. **Shrink the image.** Resize it before you paste it. For a screenshot, capture only the relevant region, such as one dialog or one stack trace, in place of the full screen.

4. **Paste or attach the smaller version** and resend your message.

5. **Update Claude Code if the error persists.** Older versions had faults that made image errors repeat. Before v2.1.166, for instance, a pasted image could remain in the conversation, so every later message failed with the same error. Before v2.1.299, images attached in VS Code, the Desktop app, or the Agent SDK while Claude was working weren't resized the way other attached images are. They were sent at original size and led to recurring image errors in long conversations.